DualEntry is a plugin listed on the Claude marketplace at claude.com/marketplace/plugins/dualentry. It lets users search, create and manage their DualEntry accounting data from a Claude conversation. The listing sums up the plugin in one line, "Search, create, and manage your DualEntry accounting data," and pitches it as a way to "run your books without leaving the conversation."